**`clear_at_least` with async tools**

`clear_at_least` makes the context editing edit `clear_tool_uses_20250919` clear tool results in larger batches. It helps in Claude Messages API conversations that use async tools. The edit leaves async results in place, so they can keep the prompt over an `input_tokens` trigger, which is the default trigger. Each new ordinary (non-async) result can then cause an older one to be cleared, and every clearing invalidates the prompt cache. Setting `clear_at_least` groups those clearings together.